**Filling in a platform comparison spreadsheet. For each way of reaching Claude, whose name goes in the "data processor" column?**

Put Anthropic in four rows: the Claude API at `api.anthropic.com`, Claude Platform on AWS, Claude in Microsoft Foundry, and Claude Models on Google Cloud (Anthropic managed). Put the cloud provider in two rows: Amazon Bedrock and Claude Models on Google Cloud (Google managed).

AWS and Google Cloud each appear on both sides, so give each offering its own row instead of one row per cloud. For Amazon Bedrock and the Google managed offering, look up retention and compliance controls in that platform's own documentation, which describes its equivalent controls.